**How can I keep a subagent away from MCP tools without listing each one?**

Q: Our MCP server exposes lots of tools, and one subagent shouldn't have any of them. Is there a wildcard in the Python Agent SDK?

A: Use the optional `disallowedTools` field of `AgentDefinition`. It lists tool names to remove from the agent's tool set, and it also understands server-level MCP patterns. Writing `mcp__server` or `mcp__server__*`, with your server's name in place of `server`, drops every tool from that server. The pattern `mcp__*` drops all MCP tools from any server:

```python
from claude_agent_sdk import AgentDefinition

agent = AgentDefinition(
    description="Reviews code changes",
    prompt="You are a code reviewer.",
    disallowedTools=["mcp__*"],
)
```

Keep the camelCase spelling, since `disallowed_tools` raises a `TypeError` on this dataclass.